**Q: Microsoft Foundry, Claude Fable 5.2, removing a tool mid-session. What header?**

Send `inline-tools-2026-09-15`. It is the beta header for mid-conversation tool changes, the feature that lets you add or remove tools through a `role: "system"` message instead of editing `tools`. For Claude Fable 5.2 it applies on four platforms: Microsoft Foundry, the Claude API, Claude Platform on AWS, and Claude Models on Google Cloud (Anthropic managed).

You may also come across `mid-conversation-tool-changes-2026-07-01`. That header works for changes that name a tool by reference, and only on the platforms that support it, so check its platform list before relying on it. Leaving `tools` unedited helps the conversation pass Claude Fable 5.2's prefix check on earlier thinking blocks.